**Feedback in the vulnerability patching loop**

Patching is the last step in the find-and-fix loop of Anthropic's guide "Using LLMs to secure source code" (May 27, 2026), which describes securing code with Claude Opus. Several of its recommendations and reports concern feedback, operating at different scales.

The smallest scale is a single test. Before a fix is written, the developer adds a new test that fails with the existing code. After the fix, that test has to pass without anything else breaking. The test keeps its value later, because in its absence the fix can regress silently and it can be hard to prove retroactively that the bug was real.

A second form of feedback goes to the model while it works. One pentester's generated patches were inconsistent, some good and some bad. That changed when the harness told the model to validate each patch by re-running the proof of concept, the demonstration of the exploit, against the patched code. With something to iterate against, patch quality jumped, which saved time on human review.

At the scale of the codebase, each fix prompts a hunt for variants. Same-pattern variants are other call sites or copies of the same buggy code. Same-class variants are further bugs of the same type, as when one SQL injection vulnerability signals that more are likely. Validated findings and patches then update the threat model, which defines what counts as a vulnerability.

Some teams had extended feedback further by connecting harnesses to events. In their setups a verified vulnerability updates the static analysis tooling to prevent a recurrence, a bug bounty report sets off automated variant analysis, or a security review starts a scan and has candidate findings attached.